**Spring cleaning after a hackathon**

Following an internal hackathon, a home-solar quoting startup has leftover machine identities and a test identity provider in its Claude organization. A developer wants to see what exists and retire the extras from Python.

These are Workload Identity Federation (WIF) service accounts (`svac_...`, non-human identities) and federation issuers (`fdis_...`, registered OIDC providers). Both Admin API resources offer `list`, whose result works in a `for` loop, and `archive`, which takes the ID:

```python
client = anthropic.Anthropic()

for service_account in client.organization.service_accounts.list(limit=20):
    print(f"{service_account.id}: {service_account.name}")
for issuer in client.organization.federation.issuers.list(limit=20):
    print(f"{issuer.id}: {issuer.name}")

service_account = client.organization.service_accounts.archive(
    "svac_01ABCDEFabcdef0123456789XY"
)
issuer = client.organization.federation.issuers.archive(
    "fdis_01ABCDEFabcdef0123456789XY"
)
print(service_account.archived_at, issuer.archived_at)
```

Each `archive` call returns the object, including `archived_at`. All of these calls need an OAuth token with the `org:admin` scope; Admin API keys don't work.